**`search_available_servers`, `enable_server` and `disable_server`**

These three calls make up the example flow for dynamic server management in the Model Context Protocol (MCP) client best practices, version 2026-07-28. The model makes them to the host:

1. `search_available_servers("CRM")` makes the host query its server registry, which reports a Salesforce server that is not connected.
2. `enable_server("salesforce")` makes the host send the server `server/discover`, which returns supported versions and capabilities, and then `tools/list`, which returns tool definitions.
3. `disable_server("salesforce")`, called when the task is complete, disconnects the server and frees context.